**Q: I peeked at one of my background sessions and it says `safe mode · customizations are off`. What did I do, and how do I get my setup back without losing the conversation?**

You started that session from your shell with `claude --bg --safe-mode`, so it runs with your customizations turned off. Claude Code's agent view (`claude agents`, research preview) reports this in the peek panel, which opens when you press `Space` on a row.

Leaving the session as it is works fine. To continue the same conversation with your customizations back on, stop the session and resume it, running both commands in your shell:

```bash
claude stop <id>
claude --resume
```